At a museum audio-guide company, one long Claude chat does everything. The developer drafts exhibit-description rules there, then asks the same chat to try them out, and she wants a cleaner way to find out whether the rules really work.

Agent Skills on Claude Platform fit this job. A Skill is a set of instructions in a `SKILL.md` file that Claude reads when it becomes relevant. The recommended way to build one divides the work between two instances of Claude. The first, called "Claude A," acts as the expert: it helps her design the instructions and refine them. The second, "Claude B," is the agent with the Skill loaded, and it tests those instructions by doing real tasks, such as writing the description for a new ceramics exhibit. She watches what Claude B does and carries her observations back to Claude A.